Long investigation prompts make for unwieldy Claude Code deep links, because everything in the `q` parameter of a `claude-cli://open` URL must be URL-encoded, with `%0A` for each line break. A shorter link is possible when the runbook prompt lives in the repository and `q` contains nothing more than its name. The feature for storing a prompt that way is Claude Code skills: save the runbook text as a `/skill` in the repo and let the link refer to it.